The ai-governance-legal cold-start interview includes a set of high-level context questions, asked lightly whether or not the user builds an AI system inventory. It asks what kind of AI touches the company (generative, classification, recommendation, automation) and who experiences it. It asks whether the company trains or fine-tunes models or only consumes third-party AI, and whether it keeps model cards or system cards. It also asks who manages vendor AI relationships and whether AI figures in decisions affecting employees or customers. Their purpose is to size the practice.